Not every Claude Tag bundle accepts changes from your own systems. A bundle is the package of access for Claude that gets attached to Slack channels and workspaces, and Claude Enterprise organizations can manage bundles with the beta Claude Tag API. For certain bundles, though, the API returns an error and the right step is to change that bundle in claude.ai. You can recognize this situation by either of two error codes in the response: `bundle_on_call` or `bundle_attachment_not_supported`.